**`Updateanoutboundcampaignstatus` (Zoom Contact Center API)**

`Updateanoutboundcampaignstatus` is the operation ID of the Zoom Contact Center API endpoint that updates an outbound campaign's status. It is a PATCH request to the campaign's `/status` sub-path, where `{campaignId}` identifies the campaign. The partner-built Zoom plugin's reference in anthropics/knowledge-work-plugins lists it under the Campaigns tag with the summary "Update an outbound campaign status".

```
PATCH /contact_center/outbound_campaign/campaigns/{campaignId}/status
```